Agent worktrees whose PR had been squash-merged used to be kept indefinitely by Claude Code, and version 2.1.105 improved stale worktree cleanup so that they get removed. A second worktree change in that version covers moving into one that already exists. For any existing worktree of the current repository, the switch is made with the new `path` parameter on the `EnterWorktree` tool.